`ip_allowlist_ip_ranges` and `ip_allowlist_enabled` together describe the IP allowlist in the effective organization settings that Anthropic's Compliance API returns. The ranges come as a `string_list` row:

```json
{
  "name": "ip_allowlist_ip_ranges",
  "type": "string_list",
  "value": ["10.0.0.0/8", "203.0.113.0/24"]
}
```

`ip_allowlist_enabled` reflects enforcement rather than the stored configuration. It is `true` only while two conditions hold: the allowlist is on, and at least one range is active.